Norton's plugin for Claude accepts five kinds of suspicious material from users: emails, texts, messages, images, and links. For whatever is shared, Norton's listing promises instant analysis along with clear cyber safety guidance. The listing says the aim is to help people avoid phishing, scams, and malicious content before they click.